**Q: I work mostly in git worktrees. How does Theme examples figure out which project a session belongs to, and what traces does that leave?**

Anthropic's Theme examples plugin asks Claude Code for the session's folder and repository, then looks from the project folder upward for an entry named `.git`. It opens no file in doing so. It writes a line to Claude Code's debug log saying how it found the project, and another whenever that changes, and these lines contain no path. That log is kept when Claude Code runs with debugging on. Should a background step fail, the plugin adds a dim line to the transcript with the error's own words, and that line is not sent to Claude.